# Code review: a Python table of Claude knowledge cutoffs

A developer submitted a small Python helper that flags questions about dates later than a Claude model's knowledge cutoff, the point at which the model's training data ends. The idea is sound. Although Anthropic keeps updating Claude's data, each model has its own cutoff and may not be aware of what came afterward.

Submitted code:

```python
CUTOFF_BY_VERSION = {
    "5": (2026, 5),
}

def after_cutoff(version, year, month):
    return (year, month) > CUTOFF_BY_VERSION[version]
```

**Review comment.** The table is keyed by version number, which assumes that all models numbered 5 share one date. They do not. May 2026 is correct for Claude Opus 5 only. Claude Sonnet 5 was trained on data up until January 2026, and the same month applies to Claude Fable 5. With the submitted table, a question about April 2026 sent to either of those two models would pass without a flag, even though it is three months beyond their training data.

Suggested change, keyed by the full model name:

```python
CUTOFF_BY_MODEL = {
    "Claude Opus 5": (2026, 5),
    "Claude Sonnet 5": (2026, 1),
    "Claude Fable 5": (2026, 1),
}

def after_cutoff(model_name, year, month):
    return (year, month) > CUTOFF_BY_MODEL[model_name]
```

The keys are product names used for this local lookup. After the change, `after_cutoff("Claude Sonnet 5", 2026, 4)` returns `True` and `after_cutoff("Claude Opus 5", 2026, 4)` returns `False`. A `True` result means the model may have no awareness of that period.